**The refund code vanished after a settings change**

Chen's data-analysis agent used to find a refund code in its refusals. After a colleague enabled `resumption` on the requests, the code is always empty, and Chen suspects a bug in the handler.

This is how the beta Messages API behaves. In a refusal, `stop_details.resumption` says whether another model can take over the turn with a token, and it is `null` when the request does not enable `resumption`. When it is set, `fallback_credit_token` (the code that refunds the cache-miss cost of a fallback retry) and `fallback_has_prefill_claim` are both `null`.

Chen's handler should read `resumption` first. Type `"available_on_other_model"` carries a `token` that expires 5 minutes after the refusal, while `"unavailable"` has none. The retry sets `model` to a permitted fallback target of the model that refused, omits `fallbacks`, and sends:

```json
"resumption": {"type": "enabled", "token": "..."}
```